The Tabs MCP connector gives AI assistants like Claude seven tools for invoices, payments and credit memos through the Model Context Protocol (MCP). The invoice tools are `invoices_get` and `invoices_list`, the payment tools are `payments_get` and `payments_list`, and the credit memo tools are `credit_memos_get`, `credit_memos_list` and `credit_memos_by_invoice`.